**The Case Analysis Memo as a Scaffold**

Law school clinics are places where law students, supervised by clinical professors, give free legal help to people who cannot afford representation. Anthropic's GitHub repository anthropics/claude-for-legal contains a plugin for them, legal-clinic (Claude for Law School Clinics), and one of its skills is `memo`. The skill builds a case analysis memo organized by IRAC, the pattern of Issue, Rule, Application and Conclusion, and flags the places where research is missing. A student turns to it to scaffold such a memo, write up their analysis, or assemble an IRAC memo for a case. What it delivers is the scaffold, not the analysis.

That limit follows from the skill's stated purpose. The case analysis memo is described as the place "where the student's thinking lives," and the instructions put the rule in two sentences: "The analysis is the student's. This skill structures; it doesn't conclude." The finished document carries a prominent "the analysis is yours" label.

The workflow proceeds in a fixed order. Issues are framed as questions, and each receives an IRAC scaffold whose Rule blocks are marked RESEARCH NEEDED, whose Application consists of STUDENT ANALYSIS prompts, and whose Conclusion is blank. Strengths, weaknesses and open questions come next, followed by a summary of research gaps.

Framing deserves particular care. A topic label such as "habitability" is not enough. The skill's own model is a full question: "Can the client assert a habitability defense to the eviction based on the broken heater, and if so, does it offset the rent owed?" A case that presents several issues gets a separate IRAC block for each one.